Hundreds of thousands of custom configurations were created by developers on EVI, the voice-to-voice platform from Hume AI. Of all the AI model selections that were specified, 36% went to one family of models, which made it the most popular choice. According to Anthropic's case study of Hume, that family was Claude.